A developer at a real estate agency extends her Zoom app so that it creates meetings for property viewings. Zoom refuses the new call and complains that her token doesn't carry the needed permissions.

She is seeing HTTP 401 with this body:

```json
{
  "code": 4700,
  "message": "Invalid access token, does not contain scopes."
}
```

Zoom error code `4700` means the token lacks required scopes, the permissions configured for the app. The common-errors reference in the Zoom plugin, a partner-built plugin in Anthropic's knowledge-work-plugins repository, fixes it in three steps:

1. Go to the app on Zoom Marketplace.
2. Add the required scopes, for example `meeting:write:admin`.
3. Request a new access token with the updated scopes.

The fix starts in the app's configuration and ends with a new token, so she completes the third step before retrying her call.